**When `Mcp-Name` says `foo` and the body says `bar`**

Suppose a request to an MCP server over Streamable HTTP carries the header value `foo` in `Mcp-Name` while the JSON-RPC body holds `bar`. The server rejects it and replies with an error whose message quotes both values:

```json
{"jsonrpc": "2.0", "id": 1, "error": {"code": -32001, "message": "Header mismatch: Mcp-Name header value 'foo' does not match body value 'bar'"}}
```

This is the sample error format given in SEP-2243 (Model Context Protocol, created 2026-02-04) for code `-32001`, called `HeaderMismatch`. The proposal is Final, so later revisions are found in the current specification instead.